Efficacy Assessments, Section 8.1 of the FDA clinical protocol template in the anthropics/healthcare clinical-trial-protocol skill, asks for the procedures for administering the study intervention (the drug, biologic or device) and the follow-up procedures after administration, such as assessment of vital signs. It also wants specifics about subsequent follow-up visits and unscheduled visits, and a note on whether a specifically qualified person, for example a physician or psychologist, should perform any of the assessments. For participants who discontinue or withdraw early, the template says it is important to capture the rationale during the final visit.